Olu administers an outbound HTTP proxy at an engineering consultancy. The proxy strips request headers that are not on its allow list, and a colleague asked him to let through whatever Anthropic-specific headers are used when reading a stored note from a memory store.

The request in question is the Claude API's beta Retrieve a Memory endpoint, `GET /v1/memory_stores/{memory_store_id}/memories/{memory_id}`. It accepts three such headers, each marked optional: `anthropic-version`, a string; `anthropic-beta`, an array of AnthropicBeta values; and `anthropic-workspace-id`, a string.

Olu adds all three names to the allow list. In the example requests, `anthropic-version` is set to `2026-10-21` and `anthropic-beta` to `agent-memory-2026-07-22`, while `anthropic-workspace-id` appears in the Claude Platform on AWS example. The Claude API example also sends an `Authorization` header with the API key, which the proxy should pass along as well.